To force SigV4 (AWS Signature Version 4) signing on a machine where `ANTHROPIC_AWS_API_KEY` is exported, pass AWS credentials when creating the beta client for Claude Platform on AWS. Anything passed at creation outranks that variable and the default AWS credential provider chain. If an access key pair and a named profile are both passed, the pair is used, and an API key passed alongside them overrides both with an `Authorization: Bearer` header. In Python's `AnthropicAWS`, the ranking from highest to lowest is `api_key`, then `aws_access_key` with `aws_secret_key`, then `aws_profile`.